Budget enforcement on the Claude Messages API needs no second edit: the token level that starts a summary (at least 50,000) and the halt afterward are configured together. The client then counts responses whose stop reason is `compaction`. A summary blocked by safeguards stops with `refusal` and escapes this test. The feature is threshold compaction, beta `compact-2026-01-12`, and the edit type is `compact_20260112`, shown here with the Python SDK.

```python
TRIGGER_THRESHOLD = 100_000
n_compactions = 0
edit = {
    "type": "compact_20260112",
    "trigger": {"type": "input_tokens", "value": TRIGGER_THRESHOLD},
    "pause_after_compaction": True,
}

response = client.beta.messages.create(
    betas=["compact-2026-01-12"],
    model="claude-sonnet-5-6",
    max_tokens=16000,
    messages=messages,
    context_management={"edits": [edit]},
)
if response.stop_reason == "compaction":
    n_compactions += 1
```